After his administrator approved an AI app for the company chat, a financial analyst could not tell where he was supposed to talk to it. Anthropic's October 1, 2025 launch of Claude in Slack, the Claude app for Slack workspaces, lists three ways. Direct messages are a private conversation with @Claude for one-on-one assistance with research, writing or analysis. The AI assistant panel opens from the Claude icon in Slack's AI assistant header in any channel. Thread participation means mentioning @Claude in a thread, after which Claude drafts a response from the conversation context for the user to review before sharing. For working through a spreadsheet question on his own, the analyst would start a direct message with @Claude. For a group discussion already underway, he would mention @Claude in that thread.